All responses from Anthropic's Claude API pass through one handler in Kenji's monitoring service. He has been guessing which ones are deletion confirmations by counting the keys in the JSON, and he wants a sturdier check.

For removing a resource from a Managed Agents session, the `type` field is that check. The beta Delete Session Resource endpoint returns a `BetaManagedAgentsDeleteSessionResource` object, and its `type` is always the string `"session_resource_deleted"`:

```json
{
  "id": "sesrsc_011CZkZBJq5dWxk9fVLNcPht",
  "session_resource_id": "sesrsc_011CZkZBJq5dWxk9fVLNcPht",
  "type": "session_resource_deleted"
}
```

Kenji's handler compares `type` with that exact value. When it matches, the handler treats the object as the confirmation from `DELETE /v1/sessions/{session_id}/resources/{resource_id}` and reads the deleted resource's ID from `session_resource_id`, leaving the deprecated `id` field unused.